Paying tokens for instructions that a request never needs is wasteful. Claude avoids this by holding only a Skill's name and description, taken from the YAML frontmatter of SKILL.md, until a task makes that Skill relevant; only then does it load the full contents along with any helper scripts and resources. Several Skills can therefore be made available without bloating the prompt. This cost efficiency comes from progressive disclosure, the loading design of Claude Skills.